How many choices belong in the model dropdown? A developer of a podcast show-notes generator asks this while adding Microsoft Foundry support. The tool relies on Claude deciding by itself when an episode needs careful reasoning.

That capability is adaptive thinking, and the count depends on hosting. Through the Messages API, Microsoft Foundry (hosted on Anthropic) lists 17 models for it, while Microsoft Foundry (hosted on Azure) lists 7: Claude Opus 5.5, Claude Opus 5, Claude Opus 4.8, Claude Sonnet 5.6, Claude Sonnet 5.5, Claude Sonnet 5, and Claude Haiku 5.5.

All 7 also appear on the Anthropic-hosted list, so the Azure-hosted set is a subset. A single dropdown for both options can offer those 7 models. A dropdown that knows the deployment is Anthropic-hosted can offer all 17.